`supports1m` and `prefer1m` are boolean attributes of an `inferenceModels` entry, the model list in Claude Desktop on 3P. `supports1m` adds a 1M-context variant of the model to the picker; set it only if the deployment accepts 1M-token context for that model. `prefer1m` shows one option for the model and requests 1M from the provider, but it does nothing unless the entry offers 1M.

```json
[{"name": "claude-sonnet-5", "supports1m": true, "prefer1m": true}]
```